**I moved every `command` into `platformOverrides` to keep things tidy, and our local MCP server vanished on some Claude Desktop on 3P machines. What happened?**

Those machines probably run versions that need a `command` on the entry itself. Older versions of Claude Desktop on 3P ignore `platformOverrides` (the per-operating-system settings in a `managedMcpServers` entry) and use the entry's values. They, and some later versions too, drop a local entry that has no `command` of its own. Until every device is updated, put the Windows values in the entry itself:

```json
{
  "name": "files",
  "transport": "stdio",
  "command": "C:\\Tools\\files-mcp.exe",
  "platformOverrides": {
    "darwin": { "command": "/usr/local/bin/files-mcp" }
  }
}
```